# Troubleshooting Missing or Slow Video: Zoom Video SDK for Web

These checks follow the guidance of the Video SDK Web reference in the partner-built Zoom plugin, found in `anthropics/knowledge-work-plugins`.

### People who were already in the session show no video

Joining mid-session does not cause existing participants' videos to render automatically. The app has to loop over the users returned by `client.getAllUser()` and attach their video itself, using `attachVideo()` rather than `renderVideo()`.

### Tiles do not keep up with the session

Confirm that all four required listeners are registered through `client.on(...)`. The reference states that proper rendering of participant video depends on listening to `peer-video-state-change`, `user-added`, `user-removed` and `user-updated`.

### A canvas displays nothing

Canvas rendering goes through `renderVideo()`, which is deprecated in favor of `attachVideo()`. Where an app must keep using it, the canvas has to be in the DOM before rendering starts. A canvas produced by `document.createElement('canvas')` and never added to the page will not display.

```javascript
// Works: the canvas is already in the DOM
const canvas = document.getElementById('my-canvas');
await stream.renderVideo(canvas, userId, 640, 360, 0, 0, 3);
```

### Performance drops as more people join

For `renderVideo()` code, check whether it creates one rendering control per participant. The reference advises a single shared control for every stream:

```javascript
const videoContainer = document.getElementById('video-container');
await stream.renderVideo(videoContainer, userId, width, height, x, y, quality);
```

It gives three reasons: several controls consume excessive resources, performance degrades significantly as the participant count grows, and one control manages internal layout efficiently.